**Q: How do I switch off the built-in tracing in the Anthropic C# client for AWS? Ideally without a code change in some environments.**

There are two ways, and either one is enough. The tracing in question is the native OpenTelemetry support that version 0.6.0 of Anthropic.Aws, the AWS package of the Anthropic C# SDK, added on 2026-10-14. In code, initialize the client with this setting:

```csharp
OpenTelemetry = false
```

Without touching code, set an environment variable instead:

```bash
export ANTHROPIC_OPEN_TELEMETRY=false
```

The variable suits your case, since you can set it in the environments where you don't want the SDK's spans and leave it out of the others. The client setting fits when the decision belongs in the application itself.